Seeing `--dangerously-skip-permissions cannot be used with root/sudo privileges for security reasons` on macOS or Linux means Claude Code was running as root or through `sudo` when `bypassPermissions` mode was started or allowed. Relaunching from a non-root account resolves it. For autonomous work inside a container, the dev container configuration is the setup to use, since Claude Code runs there as a non-root user.